**Q: Running the 3-statement-model skill inside Excel through the Office Add-in. How are projections written, and is there a recalc step?**

There is no separate recalculation step, because Excel computes natively. The 3-statement-model skill from Anthropic's anthropics/financial-services repository tells Claude to use Office JS directly when it runs inside Excel. Derived cells get formulas through `range.formulas`, and `range.values` is never used for them:

```js
range.formulas = [["=D14*(1+Assumptions!$B$5)"]]
```

That example takes cell D14 and multiplies it by one plus the driver held in cell B5 of the Assumptions tab. To move between tabs, the skill has Claude call `context.workbook.worksheets.getItem(...)`.